# Claude Tag: a federated connection fails in a guest or shared Slack channel

**Symptom.** A gateway, AWS role, Google Cloud identity, or authorization server connected through Claude Tag's **Federated agent access** page is called a federated connection. One of these can fail in a Slack channel that includes a guest, is shared with another company through Slack Connect, or is shared across workspaces in an Enterprise Grid. Claude reports an error such as:

- HTTP 502, `injection failed: this connection isn't available in this channel`
- HTTP 502, with `no identity token was issued` somewhere in the reason
- HTTP 403, `denied by policy: proxy-supplied org credentials, header values, and re-routing are not available to channel-scoped sessions`
- HTTP 403, with a reason that starts `request blocked: no rule`

**Likely causes.** Connections live in bundles, and where the bundle is attached matters. A channel rule by itself, for example, isn't enough in these channels.

The **Channel only** setting is another cause. In a channel shared across workspaces, channel-only access takes effect even when nobody there is a guest. A channel that was created at the Enterprise Grid organization level is treated as shared across workspaces, even if only one workspace shows it.

**Resolution.** Decide first who should benefit from the bundle. Attach it in the way that guest and Slack Connect channels require only when the guests, or the other company's people, should be able to have Claude use everything it contains. Then repeat the request in a new thread.

When they shouldn't have that reach, or when Claude can't use federated connections in that channel at all, make the request from a channel that is unshared and has no guests.